**I'm pulling post-meeting data out of Zoom: details, attendees, polls, Q&A, surveys, activity. Which report scope goes with which?**

Six different scopes cover those reports, per the granular OAuth scopes reference (`granular-scopes.md`) in the partner-built Zoom plugin of anthropics/knowledge-work-plugins. Each one below is listed with an `:admin` or a `:master` suffix.

| Zoom report endpoint | Scope |
|---|---|
| Get meeting detail reports | `report:read:meeting` |
| Get meeting participant reports | `report:read:list_meeting_participants` |
| Get meeting poll reports | `report:read:list_meeting_polls` |
| Get meeting Q&A report | `report:read:meeting_qna` |
| Get meeting survey report | `report:read:meeting_survey` |
| Get a meeting activities report | `report:read:meeting_activity_log` |

A full string therefore looks like `report:read:meeting_qna:admin` or `report:read:meeting_qna:master`.